Project management through Notion and Linear, writing and simplifying documentation, checking content against style guides, and working simpler, low-stakes tickets are all jobs that MagicSchool staff have given to one coding tool. Chris Rohlfs, a Staff Data Scientist at the K-12 company, named the documentation and style-guide work as his own uses and attributed the rest to colleagues. The tickets, he said, were handled "without incident." The tool in each case was Claude Code.